Nothing has to listen on a public port for Claude to call a private MCP server through an MCP tunnel, a Claude Platform feature in research preview. The machine in the quickstart needs outbound internet access, and its stack has no published ports at all. That holds for the proxy, for the `cloudflared` container and for the sample server, all of which are set to `restart: unless-stopped`. The three services are named `mcp-proxy`, `cloudflared` and `hello-mcp` in `docker-compose.yaml`.